`CLAUDE_ASYNC_AGENT_STALL_TIMEOUT_MS` is the environment variable for Claude Code's subagent stall watchdog. Its default depends on the stream watchdog, a separate check that aborts a request whose response body stops streaming. While that watchdog is on, the default equals `CLAUDE_STREAM_IDLE_TIMEOUT_MS` plus 5 minutes, which is `600000` unless you raise that variable. With the stream watchdog off, it is `600000`. Before Claude Code v2.1.257, the default was always `600000`. Python Agent SDK code sets it through `env`.

```python
from claude_agent_sdk import ClaudeAgentOptions

options = ClaudeAgentOptions(
    env={"CLAUDE_ASYNC_AGENT_STALL_TIMEOUT_MS": "120000"},
)
```